Each quarter, Hannah in finance pulls expense reports person by person, adds them up, and then looks up special budget exceptions for anyone who overspent. Her team's developer wants Claude to do it, but the data is bulky and the last step depends on the earlier ones.

Programmatic Tool Calling (PTC), where Claude writes code that calls tools in the Code Execution environment, is an ideal fit for this shape of work: many tool invocations, large results and a sequential dependency chain. The Claude Cookbook PTC tutorial (November 24, 2025, Python, `claude-sonnet-4-6`) uses this scenario. Each employee may have 100+ expense line items to fetch, parse and aggregate through `get_expenses`. The `get_custom_budget` tool can only be called after that analysis shows whether someone exceeded the standard $5,000 quarterly travel budget.